**Q: Claude Tag connect form. "Copy setup link for another admin" isn't clickable. Why?**

That button is unavailable in two cases. A setup link, which lets a teammate submit a service's secret directly to your Claude organization, works only for the Bearer and Basic credential types, so any other type rules it out. A setup link also can't carry path prefixes, so the button is unavailable when the credential has them.

If the type is Bearer or Basic and you want path limits, send the link without path prefixes and add the restriction after you approve the submitted credential. On the connector's page, open the **⋮** menu on the credential's row in the **Access from** table and select **Edit**. Where the credential has an allow rule, the **Edit connection** dialog lets you restrict it by path.